A language-tutoring app uses different Claude models for grading, lesson planning and quick drills. All three call one `save_score` function that needs well-typed arguments. The developer wants to confirm that each model can hold its calls to the schema.

Strict tool use on the Claude API (`strict: true` on a tool definition) does that, and these models support it:

- Fable: `claude-fable-5-2`, `claude-fable-5-1`, `claude-fable-5`
- Mythos: `claude-mythos-5-2`, `claude-mythos-5-1`, `claude-mythos-5`, `claude-mythos-preview`
- Opus: `claude-opus-5-6`, `claude-opus-5-5`, `claude-opus-5`, `claude-opus-4-8`, `claude-opus-4-7`, `claude-opus-4-6`, `claude-opus-4-5-20251101`
- Sonnet: `claude-sonnet-5-6`, `claude-sonnet-5-5`, `claude-sonnet-5`, `claude-sonnet-4-6`
- Haiku: `claude-haiku-5-5`, `claude-haiku-4-5-20251001`

She compares each model ID in the app's configuration with this list. If all three appear, `save_score` can be marked strict for grading, planning and drills alike.